Some of your AWS accounts might have zero data retention (ZDR) turned on by AWS already. To learn which, ask your Anthropic account team. Compare terms versions too: when the Verification Portal displays a version your company has accepted before, you can skip accepting it again. Both checks belong to a setup that is carried out for every AWS account serving Claude to your customers, which is how end-customer ZDR is configured on Amazon Bedrock.